**Enforcing a rule every time in a Claude Code plugin**

Blocking edits to protected files is a rule that has to hold on every occasion. A plugin author might first think of writing it as a skill, but a skill's instructions are loaded when its description matches the task or when the user runs it. For a rule with no exceptions, Claude Code plugins offer a component that runs automatically at a point in Claude Code's lifecycle. That component is the hook.